**Before the administrator goes on leave**

At a drone-survey firm, the cloud administrator finishes connecting Claude on her last afternoon before a holiday. Four developers will start on a flight-report writer next week, and she is deciding what to leave them.

One value belongs in the handover: the workspace ID. Everyone who calls Claude Models on Google Cloud (Anthropic managed) needs it, and it is found in the Claude Console. She should click **Open Claude Console** on the Claude page in the Google Cloud console, find the workspace ID, copy it and pass it to the developers.

Doing so before she leaves matters because of roles. Developers holding `roles/claude.user` can send messages, but among the predefined IAM roles only `roles/claude.admin` on the project opens the Claude Console. Without her note, they couldn't use the Console to look the ID up themselves.